**Why does the Claude API say my workspace must have data retention enabled?**

*I assumed our legacy zero data retention arrangement applied to every Claude model. After switching models, our calls fail with a 400. What happened?*

That assumption doesn't hold for every model. Some Claude models require 30-day data retention. When your legacy zero data retention (Legacy ZDR) arrangement doesn't cover the model you call, the Claude API responds with a 400 `invalid_request_error`:

```text
In order to access this model, your organization or workspace must have data retention enabled.
```

Claude Mythos models are the exception and return a 404 `not_found_error`. To use the model with retention, call it from a workspace that has 30-day retention enabled. You can also pick a model without the requirement, such as Claude Opus 5.5.